Catalog queries in a public library's book-finder agent return only a few lines each. The developer has the API discard older answers as chats grow, and worries about giving up a cached prompt just to free a sliver of space.

The concern is valid. Tool result clearing (`clear_tool_uses_20250919`), part of the context editing beta on the Claude API, invalidates cached prompt prefixes whenever it clears content, and a cache write follows. The `clear_at_least` parameter addresses this by ensuring that a minimum number of tokens is cleared each time. It is optional and has no default value, so it must be set explicitly.

```python
response = client.beta.messages.create(
    model="claude-opus-5-6",
    max_tokens=4096,
    messages=messages,
    tools=tools,
    betas=["context-management-2025-06-27"],
    context_management={
        "edits": [
            {
                "type": "clear_tool_uses_20250919",
                "clear_at_least": {"type": "input_tokens", "value": 5000},
            }
        ]
    },
)
```

In this Python SDK call, the floor is 5,000 input tokens, and later requests can reuse the prefix cached after the clearing.